Kwame built a Claude Code mod that logs every tool Claude uses, yet calls to the advisor tool never show up in his log. He suspects a typo in his handler.

His code is fine. Some tool calls are run by the Claude API itself during a request. Claude Code doesn't run them, so no `tool.call` or `tool.check` hook fires for them. To see these calls, he handles `turn.step`, the event for each model request, and reads `result.serverToolUses`. This hook, a JavaScript handler, is an async generator because the event streams:

```javascript
on('turn.step', async function* ($, e, next) {
  const result = yield* next(e)
  if (result.serverToolUses) $.ui.log(JSON.stringify(result.serverToolUses))
  return result
})
```

The field is absent when the response has no such calls, which explains the `if`. It requires Claude Code v2.1.290 or later.